**Q: I've kept books for years and rarely see clients tick the 1099 box in QuickBooks. Am I right that the tax-season-organizer skill looks beyond that tag?**

Yes. The skill, in Anthropic's small-business plugin, warns against flagging only the vendors that carry QuickBooks' "1099 eligible" tag, because many QuickBooks users never set that flag. Its stated view is that silently missing contractors is worse than over-flagging.

For 1099 preparation, it instructs Claude to pull all vendors with USD 600 or more in payments. Claude is then to note which vendors are 1099-eligible according to QuickBooks and which are flagged by category heuristics. The final call on the list belongs to the accountant.